**I only own the Google Cloud half of our Claude encryption key project. Where does my work begin and end?**

Your share of setting up customer-managed encryption keys (CMEK) for Claude with Google Cloud KMS has four stages:

1. Open an existing key ring or create one.
2. Create the key and label it with your Anthropic organization ID.
3. Grant Anthropic's service account access to that key.
4. Get the key's full resource name.

The resource name is your handoff: whoever adds the key in Claude needs it. All four stages work in the Google Cloud console or with the gcloud CLI, so pick whichever you prefer. Ask the Claude admin for the Anthropic organization ID before stage 2, since the label depends on it.